**Nothing has failed, but you doubt your history is stable**

Pick a conversation in which compaction ran or the tools changed, and save each body sent to the Claude API. Ignore the turns that a request adds, and check the rest against the previous request; this applies when you aren't using Claude Code. If someone else's proxy or library handles the traffic, set its outgoing request against the one you handed it, and tell its maintainer about any difference. Both comparisons hunt for altered content ahead of a thinking block, which on models with preserved thinking, like `claude-sonnet-5-5`, fails the prefix check.